**`BetaBrowserToolset20260801` and `BetaComputerToolset20260801`**

`BetaBrowserToolset20260801` is the browser toolset and `BetaComputerToolset20260801` is the computer toolset in the Claude beta Messages API. Each is a single `tools[]` entry that carries no `name` and declares a whole tool family, the browser family in the first case and the computer family in the second. The model is served the family's tool, with any members disabled via `configs` removed from that tool's schema.